Priya opened a yoga studio and is running her first monthly close with Claude on Zoho Books. Nothing on file about her business yet says where she operates, which currency she uses or when her year starts, and she doesn't want figures shown in the wrong money.

The month-end-prep skill in Anthropic's small-business plugin covers this gap. Its Zoho Books reference tells Claude to read `country_code`, `currency_code` and `fiscal_year_start_month` from the connector's `get_organization` call at the start of the close, if the business context does not already carry them.

Claude is then to use those values in three places: for every amount, for the thresholds applied during the close, and to decide whether Step 9 of the close offers the `/tax-prep` command. The governing rule is kept in the plugin's `shared/currency-and-locale.md` file.